**Testing a skill in a new chat**

A skill test in the Claude Academy course AI Fluency for Scientists (beta) takes place in a new chat, so that Claude has only the skill to go on. If memory is on, the learner turns it off for that chat only, and does so before sending the first message. The learner then runs the skill with this prompt:

```
Make up a realistic input for my [name of your skill] skill and show it to me. Then use the skill on it.
```